**Questions from an administrator setting up data residency on Claude Platform**

*Is data residency a beta feature?*
No. Its status is stable.

*Can it be combined with zero data retention?*
The feature is eligible for zero data retention (ZDR). Covered Models are subject to restrictions.

*How do I script a workspace's inference geo rules?*
The inference geo is where model inference runs. On the first-party Claude API, use the Admin API and nest `allowed_inference_geos` and `default_inference_geo` within the `data_residency` object. Both Create Workspace and Update Workspace requests accept them there.

*Must an update repeat both fields?*
It need not. Whichever field an Update Workspace request omits stays as it was.

*Does the workspace default affect Claude Managed Agents?*
It affects agents that have no pin of their own, which follow the workspace's default inference geo on every request. A pin is an `inference_geo` value in the agent's model configuration, supported on Claude 4.6 and later models, and it fixes the geography serving model requests for that agent's sessions.

*Can one session differ from its agent's pin?*
Yes, an override can be given at session creation.

*Does Managed Agents follow the workspace geo too?*
It does. Workspace geo is the Console setting for where data is stored at rest and where endpoint processing occurs, and Managed Agents respects it.

*If we self-host the sandbox, is everything on our infrastructure?*
Tool execution and the sandbox filesystem are. The contents of attached memory stores are still held by Anthropic and get copied into your sandbox for the session.